**Client-side compaction, Claude Fable 5.1. What should the summary keep?**

When your code condenses a long conversation itself, Anthropic's recommended instruction starts with:

```text
Summarize the transcript inside <summary></summary> tags.
```

It then asks Claude Fable 5.1 to preserve six things:

1. Difficulties that arose, and how they were handled or resolved.
2. Options or approaches that were raised, tried, or set aside, with the reasons.
3. Requests, decisions, agreements, things ruled out, preferences, constraints, and boundaries, stated exactly.
4. The current status: what has been covered, settled, or completed.
5. Whatever remains open, unresolved, promised, or expected next.
6. Details that are hard to reconstruct, such as names, numbers, dates, exact wording, links, and references, kept exactly.

Server-side compaction already tells the model what to retain.